Claude Code has no specialized tools named "Refactor", "Run Tests", "Install Dependencies" or "Create Migration". As Claude Academy's course on Claude with Google Cloud's Vertex AI explains, Claude Code still accomplishes such tasks, and it does so by figuring out how to combine its basic, generic tools. Those tools include `bash` for running commands, `read` for reading a file, `edit` for editing a file and `grep` for searching file contents.